A night-shift paramedic named Dev has been reviewing his crypto holdings in Claude during a quiet hour, using the Coinbase connector. He notices a price he likes and wonders whether he can buy right there in the chat, or at least see a preview of what the purchase would look like before committing to it.

He can do neither in Claude. The Coinbase connector for Claude has read-only access: it can show account information such as balances, portfolios, past orders and fees, along with products and market prices, but it does not trade. The limit covers previews as well as actual orders. The connector's listing in the Claude marketplace says: "Access is read-only; to preview or place trades, use the Coinbase app." Dev can keep checking prices in Claude, and he switches to the Coinbase app to preview the trade and place it.